**Can I get interleaved thinking through Managed Agents on Bedrock, or only on certain platforms?**

Only on certain platforms, and Bedrock isn't among them. Interleaved thinking, Claude's reasoning between tool calls, is listed for Managed Agents on three platforms: the Claude API, Claude Platform on AWS, and Claude Models on Google Cloud (Anthropic managed). In Managed Agents it is always on, as part of the adaptive thinking that Managed Agents sets.

Amazon Bedrock and Amazon Bedrock (bedrock-runtime) list the feature only through the Messages API, where it is on by default as part of adaptive thinking. Keep the two AWS names apart: Claude Platform on AWS has the Managed Agents listing, while the Bedrock entries don't.